For a year, a developer has pasted a secret into the environment of every place her chess-commentary script runs. Now she has signed in on her own computer with `ant auth login` and wants to be sure that the old secret is out of the picture.

Signing in isn't enough. While `ANTHROPIC_API_KEY` is set, the Claude SDK and the `ant` CLI use that API key and don't look for a CLI sign-in or Workload Identity Federation. Retiring the key takes two steps. First, she unsets `ANTHROPIC_API_KEY` everywhere the code runs. Second, she checks which credential the CLI now uses:

```bash
ant auth status
```

She should also look through the script itself, since a credential passed to the SDK in code comes before the environment variable.